The Kanban scenario in Canopy's `BUILD_PLAN.md` (archived repository anthropics/riv2025-long-horizon-coding-agent-demo) tests WIP limits and swimlanes. A WIP (work in progress) limit is a cap on the number of issues in a column. The tester sets a limit of 2 on In Progress, adds a third issue, and expects a WIP limit warning. Next, swimlanes by Assignee are enabled, which groups the board's issues by assignee. Dragging an issue into a different swimlane must assign it to that swimlane's user, and disabling swimlanes must bring back the flat view.